A single MakeBox plan is enough to cover every MakeBox tool for GoHighLevel and every MakeBox plugin built for GoHighLevel, so coverage is not split plugin by plugin. This claim comes from the Claude marketplace listing of the plugin that runs GoHighLevel tasks from the chat, Task Manager for GoHighLevel, and it is the listing's own description of what the plan includes.